Every Monday, a developer at a bike-rental company signs in on her laptop and copies an admin credential into a scheduled job that tidies the workspaces of the team's Claude Console organization. The credential is short-lived, so the job keeps breaking.

An access token with the `org:admin` scope manages a whole Claude Console organization, and the way to obtain one depends on who makes the calls. Signing in with `ant`, the Claude Platform command-line tool, is the route for a person at a terminal, and that person needs the admin role. Her scheduled job is an automated caller. If the platform that runs it has an identity provider, it should use Workload Identity Federation: an admin creates a federation rule that grants the `org:admin` scope, and the job gets its token that way. The service account behind the job has its own role requirement, set by the federation's permission boundaries.